**Specifying the input format for an MCP prompt**

A server author who wants a list or a date from the user cannot declare an array or date type for it in a Model Context Protocol (MCP) prompt, because prompt arguments carry no type and each value travels as a string. The format has to be spelled out in words, such as "First day of the trip, as YYYY-MM-DD" for a date. A list is handled the same way:

```json
{
  "name": "interests",
  "description": "Comma-separated list of interests"
}
```

The field where that wording belongs is the argument's `description`.